Extending a `basic` credential from `api.example.com` to a further host calls for an update body with two parts in the Claude Tag API, a beta for Claude Enterprise organizations only:

```json
{
  "allowed_hosts": ["api.example.com", "crm.example.com"],
  "auth": {"type": "basic", "username": "YOUR_USERNAME", "password": "YOUR_PASSWORD"}
}
```

Both hosts appear because a host or path-prefix list in an update replaces the old one entirely. The secret appears because the credential now matches new requests, and omitting it in that case produces a `400` with the code `credential_auth_required`.